On Monday morning an operations lead at a trading firm is asked to explain something an AI assistant did on Friday through a tool connected over the Model Context Protocol (MCP). His team keeps a home-made log, and he discovers that nobody ever agreed on which details of a tool call were worth recording.

His question falls within the scope of the MCP Financial Services Interest Group (FSIG), under the heading of auditability and operational control. The group works to identify what a financial institution needs to know about an MCP tool call for two purposes: reviewing an action and investigating an incident. He can bring Friday's case as a use case, describing what he needed to know and could not find, so that FSIG can look first at how existing MCP primitives address it and take any unresolved gap to the appropriate Working Group.